A developer notices a property in a Claude API response body but finds no corresponding field on the Go struct, perhaps because the installed Anthropic Go SDK doesn't cover that API feature yet. The data hasn't been thrown away. Undeclared properties are gathered under the response's `JSON` metadata, in a `map[string]respjson.Field` named `ExtraFields`, and their raw JSON can be read by name.

```go
field := res.JSON.ExtraFields["my_unexpected_field"]
fmt.Println(field.Raw())
```